Hourly metering and a monthly invoice in arrears describe how Claude Platform on AWS is paid for: you use the service first, and the charge follows on your AWS bill through AWS Marketplace. Nothing is prepaid. The unit in which that usage is denominated has neither a balance to track nor a commitment attached to it. That unit is the Claude Consumption Unit, abbreviated CCU.